# What a Claude Tag Bundle holds: the Get Bundle Plugins method

In Claude Tag, a Bundle holds Plugins, and those Plugins load in the sessions that can use the Bundle. Knowing a Bundle's contents therefore tells you which Plugins those sessions get from it. The Claude API exposes that list through Get Bundle Plugins, a beta organization endpoint:

```
GET /v1/organizations/claude_tag/bundles/{bundle_id}/plugins
```

The method answers one question: which Plugins are in this Bundle? It answers with the Plugins' identifiers.

## The returned object

A successful call returns a `BetaClaudeTagBundlePlugins` object, which has three fields.

| Field | Type | Content |
|---|---|---|
| `type` | string | Always `"bundle_plugins"` |
| `bundle_id` | string | The Bundle's identifier, which starts with `capp_` |
| `plugin_ids` | array of strings | The identifiers of the Bundle's Plugins |

Two properties of `plugin_ids` matter when reading the result. The first is order: the identifiers appear in the order the Bundle holds them, so the array reflects the Bundle's own arrangement. The second is the empty case: a Bundle with no Plugins produces an empty array.

Suppose an administrator asks whether sessions that use a certain Bundle load anything from it. If Get Bundle Plugins returns `"plugin_ids": []`, the Bundle holds no Plugins. If the array has three entries, those three Plugins load in the sessions that can use the Bundle, and they are listed in the Bundle's order.